Mid-conversation system messages (`role: "system"` entries inside `messages`, supported on select Claude models) have a rule about what comes immediately before them. If the message carries `text`, `tool_addition`, or `tool_removal` blocks, the preceding entry must be one of two things: a `user` turn, which may contain `tool_result` blocks, or an `assistant` turn that ends in a server tool result. Any other predecessor makes the Claude Messages API return a 400 error. This placement after a `user` turn is valid:

```json
[
  {"role": "user", "content": "Summarize the meeting."},
  {"role": "system", "content": "Keep summaries to three sentences."}
]
```